**Q: I'm drafting a stats plan with Anthropic's clinical trial protocol skill. What are my options for dealing with missing outcome data?**

The Step 4 file of the clinical-trial-protocol skill, `04-protocol-operations.md` in the anthropics/life-sciences repository, gives three candidate primary approaches for protocol Section 9.4.10 (Missing Data Handling). They are MMRM (Mixed Model for Repeated Measures), multiple imputation, and LOCF (last observation carried forward). You pick one based on your endpoint and study design. The skill treats LOCF as generally not recommended unless it is the standard in your field. Naming a method is not enough: the skill also asks for a written rationale that justifies the choice from the missingness patterns you expect and from the literature.